The channel allocation framework in the campaign-plan skill of Anthropic's marketing plugin splits a budget into five categories. Paid acquisition (search ads, social ads, display) gets 30-40%. Content production (blog, video, design, ebooks) gets 20-30%. Events and sponsorships (conferences, webinars, meetups) get 10-20%. Tools and technology (analytics, automation, CRM) get 10-15%. Testing and experimentation (new channels, A/B tests, pilots) gets 5-10%. The skill calls this a common starting framework, to be adjusted based on goals and historical data.